The ppt-template-creator skill in Anthropic's anthropics/financial-services repository fills in a SKILL.md template whose presentation code starts by loading `assets/template.pptx`. All existing slides are deleted first, one at a time in a `while` loop, and only then are new slides added from the template's layouts, with `LAYOUT_IDX` standing for the chosen layout's index.

```python
from pptx import Presentation

prs = Presentation("path/to/skill/assets/template.pptx")

# DELETE all existing slides first
while len(prs.slides) > 0:
    rId = prs.slides._sldIdLst[0].rId
    prs.part.drop_rel(rId)
    del prs.slides._sldIdLst[0]

# Add slides from layouts
slide = prs.slides.add_slide(prs.slide_layouts[LAYOUT_IDX])
```